**We're strict about types on my team. Can agent results come back as real typed objects instead of loose dictionaries?**

They can. Structured outputs in the Claude Agent SDK, the feature that returns validated JSON matching a schema you define, work with two schema libraries. In TypeScript, write the schema with Zod. In Python, write it with Pydantic. Either library generates the JSON Schema for you and lets you parse the agent's response into a strongly typed object, with autocomplete and type checking. TypeScript users should note a version detail: the SDK validates schemas with JSON Schema draft-07 and rejects schemas that declare a newer version, while Zod targets draft 2020-12 by default. Pass `target: "draft-7"` when converting, shown here for a Zod schema named `FeaturePlan`:

```typescript
const schema = z.toJSONSchema(FeaturePlan, { target: "draft-7" });
```